# First afternoon with the package: a workshop handout

Participants need Xcode 27 (beta), an OS 27 beta target (iOS, macOS, visionOS or watchOS) and a Developer API key scoped to one workspace. The subject is Claude for Foundation Models, a beta Swift package that makes Claude usable through Apple's `LanguageModelSession`.

**1. Pick a credential.** The `auth:` parameter decides how requests are authenticated. For today, use the development mode:

```swift
let model = ClaudeLanguageModel(name: .sonnet5, auth: .apiKey("YOUR_API_KEY"))
```

Do not release a build in this state. Anyone can extract the key from a shipped app, and their requests are charged to your account. Production apps switch to App Attest or to `.proxied(headers:)`, which routes traffic through your own back end.

**2. Request a typed value.** With a `session` created on that model, define a `@Generable` struct, describe its properties with `@Guide`, and pass the type as `generating:`.

```swift
@Generable
struct Trip {
  @Guide(description: "Destination city") var destination: String
  @Guide(description: "Length in days") var days: Int
}

do {
  let response = try await session.respond(to: "Plan a trip to Tokyo.", generating: Trip.self)
  print(response.content.days)
} catch ClaudeError.missingCredential {
  // Prompt for a Developer API key.
} catch {
  print(error.localizedDescription)
}
```

The value is produced through structured outputs, which works only with a model whose capabilities include structured output.

**3. Study the two catch clauses.** A failed authentication is reported with the package's own `ClaudeError` type: `.missingCredential` ordinarily, `.attestationFailed` once the app uses App Attest. The final clause is the only one that can receive unmapped API errors such as a permission error or an invalid request, because their type is not public. `localizedDescription` holds the API's message. Transport errors arrive there as well.